A purchasing officer at a large urban district needs vendor forms completed before teachers start using Claude. Meanwhile, the chief technology officer wonders whether the high schools and the elementary schools could run as separate organizations. The district already works with an Anthropic account team, yet neither of them knows whom to ask.

Both can go to their account contact. When a US K-12 district setting up Claude for Teachers works with an Anthropic account team, it can reach out to that contact for three kinds of request: procurement paperwork, security reviews, and multi-organization setups. The vendor forms fall under procurement paperwork, and the question about separate organizations is a multi-organization setup. This route applies only to districts that have an account team. General setup questions go to Claude Support, which remains available to this district as well.